**Custom connectors and the Unverified mark in Claude**

A Custom connector in Claude is one that the user added themselves, and Anthropic has not reviewed it. Custom is one of Claude's three connector labels, alongside Verified and Community, which both reflect some review by Anthropic. While a Custom connector's MCP App is open, Claude can mark the connector **Unverified**.